"Insufficient scope: organization data" is a 403 `permission_error` case in the Claude Compliance API, with this message:

```text
Missing required scopes. Got: ['read:compliance_user_data'] Needed one of: ['read:compliance_org_data', 'read:org_audit']
```

It appears when a key without `read:compliance_org_data` calls an organizations, roles, groups or effective-settings endpoint, or the Security posture endpoint. Two causes are common: a Compliance Access Key (`sk-ant-api01-...`) was created without the scope, or a Console Admin API key (`sk-ant-admin01-...`) was used.